The `CMAScheduledRunsMissed` rule ships in `monitoring/prometheus-alerts.yaml` inside the archive of your self-hosted Claude Managed Agents release. It alerts you when a run of a scheduled deployment, an agent started at set times, starts no session. Load it only after your server's metrics are being sent to Prometheus. Once it fires, search the server's log for `deployment_id` to identify the deployment involved.